Once staging has shown what a Claude Managed Agents agent needs, the openshell-policy reference in anthropics/claude-quickstarts turns to holding it to the agreed access. A person first freezes the policy and narrows the ceiling, the most access that kind of agent may have, so that it fits. From then on agents cannot propose rules, every OpenShell sandbox is proved by the dispatcher, and the only way to alter `policy.yaml` is a reviewed, CI-proved commit. That second phase, following Discover, is named Run.